**Q: Claude Desktop doesn't like my DSA key and I need an ECDSA one. I've never generated a key before. What do I type?**

These steps apply when `ssh-add -l` lists your DSA key. Run them in a terminal, using PowerShell on Windows. First create the key and accept the default file name:

```bash
ssh-keygen -t ecdsa -b 384
```

If it asks whether to overwrite a file, enter `n` and use your existing `id_ecdsa` key from then on. Next, load the key into the SSH agent:

```bash
ssh-add
```

Keep the DSA key in place, including in the agent, which may hold your only copy. You still need to add the ECDSA key to each server that you reach with the DSA key.